**Summarized thinking after a tool result**

Summarized thinking, requested with `thinking={"type": "adaptive", "display": "summarized"}`, shows how Claude interprets a tool result when it thinks after reading one. In a Claude Cookbook example, a user asked about a London meetup the next evening and the weather tool returned 62 and cloudy. The thinking block from Claude Sonnet 5.5 noted that this was current conditions rather than a forecast, and that it should be upfront about the limitation. Its final answer then flagged the point under a heading about the limits of the data.